A lab manager is tired of watching each new rotation student rebuild the same analysis and rediscover how to call the group's in-house sample service. He wonders whether Claude Science is limited to the skills it ships with. It is not. Anthropic describes the skill catalog as "opinionated but open", and names three ways a lab can add to it.

First, any working pipeline can be saved as a reusable skill, so the analysis that already works need not be rebuilt. Second, the lab can build a custom specialist for its own methods from inside any session. Third, it can wrap an internal API once so that every future session inherits it, which answers the sample service problem.

One control applies: skill persistence is among the actions gated by Claude Science's human-approval broker.